# Troubleshooting: Claude has gone quiet in a Claude Tag thread

**Symptom.** You asked Claude for something in a thread and no reply has appeared for a while.

**First, check before you act.** Send this command in the thread:

```text
@Claude !status
```

Claude responds with a short note that only you can see. The check leaves any running work untouched and is not treated as a new request. A heading states whether the note covers this thread, this channel, or this DM, and the status follows:

```text
Claude in this thread
I'm still working in this thread (started 6m ago).
• Muted: no (mute with `!mute`)
```

Expect no description of the task, since the note neither quotes the conversation nor says what Claude is working on. `!status` does not work in a Slack Connect channel, which is a channel shared with another company.

**If the session is stuck.** A session is the working conversation that Claude holds for the thread. Replace it:

```text
@Claude !restart
```

Claude archives the current session, starts a fresh one, and confirms when the replacement is ready. The new session rereads the thread, so whatever is written in the messages carries over, and everything else the old session held is dropped.

**If the restart fails.** Claude tells you when it can't complete the restart, and you can send `!restart` again.

**If you can't restart at all.** The command needs the same access as messaging the session directly. Someone who can only observe the thread cannot restart it.

**If Claude treats your command as a request.** Look for extra words. Both `!status` and `!restart` must stand alone after `@Claude`, as must `!help`, `!configure`, `!mute`, and `!unmute`; added text makes the message an ordinary prompt.